When the cost of a wrong answer is high, it helps to have the problem attempted independently several times and to have adversarial agents try to break the result before anyone sees it. When the job is modernization, the need may be a framework swap, an API deprecation, or a language port across thousands of files, done end-to-end. Anthropic names both kinds of work as use cases for dynamic workflows in Claude Code.